**Q: I build on a Mac but deploy to Linux x64 servers. Can one `bun build --compile` output of my TypeScript Agent SDK app cover both, or how do I build for the server?**

One output covers one platform. Each executable compiled with `bun build --compile` embeds a single platform's Claude Code binary, so the platform package named in your file-asset import has to match the `--target` you build for.

To cross-compile, install the platform package that doesn't match your build machine. For Linux x64:

```bash
npm install @anthropic-ai/claude-agent-sdk-linux-x64 --force
```

Then point the embedding import at that package instead of a macOS one such as `@anthropic-ai/claude-agent-sdk-darwin-arm64`. The rest of the TypeScript Agent SDK pattern is unchanged: call `extractFromBunfs()` at startup and pass the returned path to `pathToClaudeCodeExecutable`.